**I spend a lot of my day clicking around Epiq Access hunting for numbers. Would the Claude plugin actually save me from that, or do I still have to dig through the platform myself?**

According to its listing on the Claude marketplace, the Epiq Access plugin is meant to spare you that navigation. The listing says you can identify data quickly by asking questions in natural language, without moving through the platform. It also claims that the plugin enhances decision-making by connecting to project and support request metrics from Epiq Access. In practice you type an ordinary question to Claude, such as "Show me my open work requests" or "Do I have any open tickets?", both of which the listing gives as examples.